**Can you show the actual settings for hooking direnv into Claude Code? Half my team uses devbox, if that matters.**

Add both hooks to `~/.claude/settings.json`. They write to `CLAUDE_ENV_FILE`, which Claude Code runs before each Bash command:

```json
{
  "hooks": {
    "SessionStart": [
      {
        "matcher": "startup|resume|clear|fork",
        "hooks": [
          { "type": "command", "command": "direnv export bash > \"$CLAUDE_ENV_FILE\"" }
        ]
      }
    ],
    "CwdChanged": [
      {
        "hooks": [
          { "type": "command", "command": "direnv export bash > \"$CLAUDE_ENV_FILE\"" }
        ]
      }
    ]
  }
}
```

`CwdChanged` has no matcher here. In every directory containing an `.envrc`, run `direnv allow` one time so direnv has permission to load the file. For devbox or nix users the structure stays the same: substitute `devbox shellenv` or `devbox global shellenv` for `direnv export bash`.